Finding out why a Claude Managed Agents session stopped requires listing that session's events and reading `stop_reason` on the latest `session.status_idle` event. Neither the session object nor the `session.status_idled` webhook body contains the field. The webhook body likewise leaves out `outcome_evaluations` and credential secrets, and a handler that wants current state retrieves the resource by the ID it received. This deliberate design is known as the thin payload.